Market commentary and analyst notes are finance text, and a RAG (retrieval-augmented generation) pipeline that passes them to Claude can use an embedding model tuned for that field. Voyage AI by MongoDB, an outside provider, has one optimized for finance retrieval and RAG. Expect a 32,000-token context and vectors of exactly 1024 dimensions, the single size it produces. Look for it in the previous generation under the name `voyage-finance-2`.